**Q: I've written plenty of shell and could just pipe JSON into my hook by hand. What does plugin-dev's test runner add?**

`test-hook.sh`, part of the hook-development skill in the plugin-dev toolkit for Claude Code plugins, does five things around the run. It sets up the environment variables `CLAUDE_PROJECT_DIR` and `CLAUDE_PLUGIN_ROOT`. It measures the hook's execution time, validates the output JSON, shows the exit codes along with their meanings, and captures environment file output. You get these by passing it the hook script and an input file, adding `-v` for detailed execution information:

```bash
./test-hook.sh -v my-hook.sh test-input.json
```